**Q: We run a no-login MCP server and now want a real quota for each person, including people on claude.ai. A colleague says that means adding OAuth. Is she right?**

She is. The abuse-protection reference in the `build-mcp-app` skill of Anthropic's `mcp-server-dev` plugin says: "If true per-user limits matter, that's the trigger to add OAuth." Without auth, a hosted server has no token, and its stateless transport provides no session ID, so there is no per-user identity to attach a quota to. Per-IP limits work for direct-connect hosts like Claude Desktop and Claude Code, but claude.ai users all arrive through Anthropic's shared egress IPs, where only the aggregate pool can be limited.